**Running one agent, or all seven phases**

To explore a feature, design an architecture or review code on its own, a user can ask for a single agent in plain language. "Launch code-explorer to trace how authentication works" explores a feature, "Launch code-architect to design the caching layer" designs an architecture, and "Launch code-reviewer to check my recent changes" reviews code. For a new feature, the recommended route is the guided workflow through all 7 phases:

```bash
/feature-dev Add rate limiting to API endpoints
```

Both usage patterns belong to Anthropic's Feature Development Plugin.